Directory submission of an MCP app has three requirements in Anthropic's `build-mcp-app` skill. Authentication must be OAuth or authless (`none`), the tools must carry `annotations`, and the submission needs 3–5 PNG screenshots. Static bearer authentication is for private deployment only and blocks listing. The skill refers developers to `references/directory-checklist.md`, and its example tool shows what annotations look like:

```typescript
annotations: { title: "Pick Contact", readOnlyHint: true },
```